A nurse is thinking about buying a refrigerator on instalments. She wants to know whether her Bajaj Finance card has enough room left, and she also has questions about fees and whether she qualifies for one of the lender's products.

She can ask Claude about both through the Bajaj Finance connector. For her EMI Network Card, where EMI refers to an instalment payment, the connector shows the limit, the status and the card details. It also answers questions about Bajaj Finance products, charges and eligibility. After signing in with her registered mobile number, she might start with "How much limit is left on my EMI Card?" and then ask about the charges. The connector will not submit an application on her behalf, because it is read-only.